**Who reads Claude Sonnet 5.6 and Sonnet 5.5 thinking blocks**

Claude Sonnet 5.6 produces thinking blocks that only two models with preserved thinking read: Sonnet 5.6 and Claude Opus 5.6. Preserved thinking is the Claude Platform feature that determines which earlier reasoning a model can use. Claude Sonnet 5.5's blocks are read by Claude Fable 5.2, Claude Mythos 5.2, Opus 5.6, Claude Opus 5.5, Sonnet 5.6, and Sonnet 5.5. Claude Fable 5.1, Claude Mythos 5.1, and Claude Haiku 5.5 can't read them.